**Text tokens and visual tokens: the two charges on each PDF page**

Text tokens and visual tokens are both counted for every page of a PDF sent to the Claude API. The extracted text typically takes 1,500–3,000 tokens per page, with content density deciding where a page falls. The page's image adds at most 1,568 visual tokens. That ceiling is identical on every Claude model, since the API fits page images within the limits of the Standard resolution tier.